# How to run the tests in anthropic-sdk-python

The repository for the Anthropic Python SDK (`anthropic` on PyPI) runs its suite through `./scripts/test`, which also passes arguments along to pytest. These steps follow the repository's CLAUDE.md.

**1. Run the full matrix.**

```sh
./scripts/test
```

One invocation makes several passes. The suite runs under Pydantic v2 on both the oldest and the newest supported Python, then under Pydantic v1 on the oldest Python alone, since Pydantic v1 doesn't support the newest. The newest Python also runs the MCP tests against `mcp>=2`. To run just one version, set `UV_PYTHON`.

**2. Opt in to live tests when you want them.** Nothing in a default run calls a real endpoint, because the tests that do are skipped. This variable turns them on:

```sh
ANTHROPIC_LIVE=1 ./scripts/test
```

**3. Treat a new warning as a failure.** pytest is configured with `filterwarnings = error`, so a warning that your change introduces fails the suite.

**4. Refresh snapshots with `-n0`.** The suite runs under xdist, so a snapshot refresh needs that flag:

```sh
./scripts/test --inline-snapshot=fix -n0
```

For HTTP snapshots, add `--http-record`:

```sh
./scripts/test --inline-snapshot=fix -n0 --http-record
```

**5. Keep the `httpx` alias in the tests.** The v1 SDK is built on `httpx2`. The file `tests/_alias_httpx.py` makes `import httpx` resolve to `httpx2`, which lets `respx` mock the client. Outside the tests, write `import httpx2`; only the vendored files alias it.